An operations engineer opens a slide's XML because an arrow sits slightly too far left, and he cannot tell which numbers control its placement.

The pitch-deck skill's PowerPoint XML Reference (Pitch Agent plugin, repository anthropics/financial-services) shows the layout. A shape is a `<p:sp>` element with `<p:nvSpPr>`, which carries its ID and name, and `<p:spPr>`, which carries position and size:

```xml
<p:sp>
  <p:nvSpPr>
    <p:cNvPr id="11" name="Arrow Down"/>
    <p:cNvSpPr/>
    <p:nvPr/>
  </p:nvSpPr>
  <p:spPr>
    <a:xfrm>
      <a:off x="2500000" y="3000000"/>
      <a:ext cx="300000" cy="500000"/>
    </a:xfrm>
    <a:prstGeom prst="downArrow">
      <a:avLst/>
    </a:prstGeom>
    <a:solidFill>
      <a:srgbClr val="E67E22"/>
    </a:solidFill>
  </p:spPr>
</p:sp>
```

Inside `<a:xfrm>`, `<a:off>` gives the position and `<a:ext>` the size. Both use EMUs, a unit of which 914400 make one inch. He changes `x`, working on a backup copy as the reference requires, and leaves `id` alone because shape IDs must be unique on each slide.